Tracing how weaknesses in a codebase link up, from an attacker's point of view, is the method that the Claude Marketplace listing describes for one of Rubrik's products. Claude does the tracing on a secure copy of the customer's GitHub or Azure DevOps repositories, and the customer's own architecture, code and security context serve as the basis for the analysis. The product that works this way is Rubrik Code Guardian, an AI code security service.